A department head has five minutes before a design review and needs the outcome of a protein binder campaign at a glance. In the dossier template of binder-gauntlet, the skill for designing and checking de novo miniprotein binders in Anthropic's life-sciences GitHub repository, section 0, the Summary, is limited to 5–8 lines. Those lines state how many designs pass the consensus rule, which the designer stated in advance. They give the controls' scores. They report how many candidates were set aside and the commonest reason for doing so. They name the two or three developability flags that recur across designs, and they say what was not checked. The department head gets the pass count, the controls' scores and the gaps together before opening the detailed sections.